To give teammates a Specialist that you added to Claude from the closed Claude Science desktop app, treat it as a plugin, because that is the form Specialists take after the move. On a Team or Enterprise plan, the sharing steps match those for a skill, using **Share** in the item's menu and adding people. The place to do it is your plugins, at claude.ai/customize/plugins/yours.